`thinking: {"type": "disabled"}` is not supported on Claude Fable 5 or Claude Mythos 5. Both models launched on June 9, 2026 with adaptive thinking as their sole thinking mode, so there is no way to switch thinking off with that setting. Two other request features are unsupported as well, and each of them returns a 400 error: manual extended thinking budgets, and assistant prefill.

```
thinking: {"type": "disabled"}
```